**Browser `confirm` decisions rest on the most recent state report**

`confirm`, the callable that approves or refuses calls on Claude's beta browser toolset, gives an approval that is based on the last state report. The state report is supplied by `_browser_state` in the Python SDK and `browserState` in the TypeScript SDK. The page may change once that report has been made, and the SDK runs the approved call without checking the page a second time.